Hosting none of Claude Managed Agents yourself is the starting position. Anthropic runs the model, runs the service that provides the API and agent loop, and runs the places where an agent's tools execute commands and handle files. Those places are containers, VMs, or other isolated workspaces, and they are called sandboxes. The option in which Anthropic hosts them along with everything else is the default, and it goes by the name cloud sandboxes.